The onboarding reference of the hiring-screener skill is a file at `small-business/skills/hiring-screener/reference/onboarding.md` in the anthropics/knowledge-work-plugins GitHub repository, part of Anthropic's Small Business plugin. It spans the stretch from "they said yes" to the end of the new hire's first 30 days. Once the business owner picks someone, it instructs Claude to generate an onboarding checklist with an owner and a date on every line. That checklist has six groups: paperwork, payroll and benefits, access and accounts, equipment, people and schedule, and learning.